**Anatomy of a route entry in an MCP tunnel proxy config**

A route entry pairs a name with the internal URL of a server that a Claude Enterprise MCP tunnel reaches:

```yaml
routes:
  docs: http://docs-mcp.example.corp:8080
```

On the left, the name is limited to lowercase letters, digits, and hyphens. On the right, the URL has the form `scheme://host:port` and ends at the port, with no path. An `https://` URL brings one more requirement from the proxy settings: either `include_system_cas` or a mounted `ca_file`.